**Program approval is separate from feature approval**

An entity approved for Enterprise Frontier Safeguards does not thereby have any particular feature approved; a caller of Anthropic's beta User Profiles API has to look up the feature it needs in the `features` map. Approval of the entity itself shows as `active`. An awaited decision shows as `pending`, while `rejected` covers both an entity that Anthropic has declined and one that it has removed from the program. These three values, which record Anthropic's decision on the entity a profile represents, appear in the `status` field of `BetaUserProfileEfsProgram`.